**What breaks when I archive a Claude workspace through the API? One of our jobs writes to it with an organization-scoped key, so I'm hoping that one survives.**

That job loses access too. Archiving can't be undone: within seconds, every Developer API key created for the workspace is archived, and keys scoped to the organization can no longer act in that workspace. Move the job before you make the call. Historical data is kept for reporting.

In the Anthropic Python SDK, with Admin API credentials, pass the workspace ID as a positional argument. The returned workspace includes `archived_at`:

```python
import anthropic

client = anthropic.Anthropic()

workspace = client.organization.workspaces.archive("wrkspc_01JwQvzr7rXLA5AGx3HKfFUJ")
print(f"archived_at: {workspace.archived_at}")
```

Archiving the Claude Code workspace also stops members from signing in to Claude Code through Console billing.